A `passthrough` user profile on the Claude API represents a company that buys API access from you. Its ID should stay the same on every request in a conversation. If a conversation switches to or from a `passthrough` ID partway through, the conversation can lose its earlier thinking blocks, and Claude then answers without that reasoning. A switch between that ID and no ID counts too.